A nightly inventory script written by Tomás, a developer at a publishing house, calls the Claude API for the list of skills and always gets exactly 20 back. He knows there are more, and he would like larger batches so that the job makes fewer requests.

Twenty is the default page size of the List Skills endpoint, `GET /v1/skills`. The optional `limit` query parameter is a number that sets how many results are returned per page. Its minimum is 1, its maximum is 1000, and it defaults to 20 when omitted.

```bash
curl "https://api.anthropic.com/v1/skills?limit=1000" \
    -H 'anthropic-version: 2026-10-21' \
    -H "Authorization: Bearer $ANTHROPIC_API_KEY"
```

Because `limit` governs only the size of one page, Tomás should still check the response's `next_page` field. A value other than `null` is the token for further results.